Who runs the script when Claude writes code to compute an answer? For a user-defined tool in the Claude API, the developer's application does the executing. There is an alternative in which the code runs on Anthropic's infrastructure, inside a secure, sandboxed container, and the application only includes a tool definition in its request without executing anything on the client. That alternative is the code execution tool, one of the API's server-side tools.